Imagine a team that moves its coding agent to a Claude model with lower token prices and sees more tasks fail. Each of those failures gets paid for three times: once for the tokens of the failed attempt, once for the retry, and once for whatever damage the failure causes downstream. None of that shows up when token rates are compared side by side. The figure that captures it is cost per completed task, and a team on Claude Platform should compute it for every candidate model using its own traffic.